The intake interview of `/employment-legal:matter-workspace new <slug>`, in the employment-legal plugin of Anthropic's claude-for-legal repository, collects seven items. They are the client (the party represented, or the internal business unit if in-house); the counterparty, which may be multiple; the matter type; the confidentiality level; key facts, in 2–5 sentences on what the matter is about, who the stakeholders are and what is at stake; matter-specific overrides to the practice playbook; and related matters, given as the slugs (short names) of connected matters.